**Are URL paths ever legal in Claude Managed Agents domain lists? A colleague swears they're hostname-only.**

Your colleague is right about `web_fetch`, but `web_search` has an exception: its domains may carry a path suffix, as in `example.com/blog`. The path must be free of spaces, `?`, `#`, and the characters `$ , | ^ !`.

```python
{"name": "web_search", "allowed_domains": ["example.com/blog"]}
```

That Python `configs` entry for the agent toolset is valid in format, whereas the same domain on a `web_fetch` entry is not accepted. Even on `web_search`, prefer plain hostnames. The search provider matches a path suffix as a URL pattern rather than as a strict host rule.